**Cloud admin here, pulled into an EFS project late. They asked me for a "Safety data bucket." What is it, and who owns it?**

You own it. The Safety data bucket is a bucket in your organization's own cloud account, and a Claude workspace uses it for Sealed Safety Data: prompts, responses, and model reasoning, encrypted in Anthropic's format. Keeping that data in your bucket is called customer-owned storage.

Enterprise Frontier Safeguards (EFS), which is in beta, requires a Safety data bucket, and a workspace that stops using customer-owned storage leaves EFS. On Claude Platform, the bucket can be in Amazon S3 or Google Cloud Storage. It's selected under **Sealed Safety Data storage** on the workspace's Data retention page. Owning the bucket doesn't let your team read the Sealed Safety Data inside it.